**Decision guide: which skill fits an odd number in Google Analytics 4**

An unexpected figure in Google Analytics 4 (GA4) can have several origins. GA4 Skills by Automations.app, a Claude marketplace plugin of read-only skills, assigns different symptoms to different skills. The questions below sort three of them.

**Is the figure very recent, or has it changed since it was first seen?**
Start with `ga4-freshness-realtime-triage`. This skill handles realtime monitoring, daily and intraday data freshness, delayed processing and attribution revisions. Its job includes telling apart three conditions that can look alike: data that is unavailable, figures that are provisional, and incidents that have been verified.

**Could the events themselves have been redefined?**
Turn to `ga4-event-definition-drift`. It diagnoses duplicate events and renamed events, along with changes to registered custom dimensions and to key-event definitions. The material it works from is sanitized event-level aggregates together with evidence of what changed.

**Do two acquisition reports show totals that do not match?**
Choose `ga4-acquisition-scope-bridge`. It reconciles GA4 acquisition reports across first-user, session and event attribution dimensions, and it diagnoses why totals by source/medium, by campaign and by channel answer different questions.

The three skills therefore divide by the suspected cause. Timing and processing belong to the first, the definition of what is being counted belongs to the second, and the dimension on which traffic is attributed belongs to the third.